**Once Claude has answered, my upload gets wiped, right?**

*I sent a spreadsheet last week for a one-off analysis and figured it vanished when the response came back.*

No. A file uploaded through Claude's Files API is retained until one of two things happens: someone explicitly deletes it, or it reaches its configured expiration. Finishing a Messages request triggers neither. The API is built so that you upload once and reuse the `file_id` across many requests, which means the file stays stored between them.

The Files API is also not eligible for zero data retention (ZDR). To clear out that spreadsheet, list your files, find its `file_id`, and delete it. Both operations are free. While it remains stored, any API key with access to the workspace can access it.